**Q: The linter is complaining about my change to Anthropic's Rust SDK, and I'm tempted to just suppress the warning. How do reviewers feel about that?**

The CLAUDE.md of anthropic-sdk-rust says to rarely silence a checker. Its reasoning is that a suppression usually means the code is doing something wrong, so you should fix the code or its types first. If a suppression does stay, it names the rule it silences and has an obvious reason.

The file takes a similar line on types: "Type safety comes first." It accepts that going around the type system is occasionally necessary, but treats doing so as usually a sign that something should be restructured.